Claude 3.5 Sonnet, acting as judge in the recorded end-to-end evaluation of the Claude Cookbook guide "Retrieval augmented generation" (July 2, 2024), graded on substance and not on exact wording. It compared the system's Generated Answer with a reference Correct Answer and accepted extra detail, different formatting, small wording changes and even a missing minor detail. Two limits applied: the answer could not contradict the Correct Answer, and it could not leave out critical information. For example, the judge treated "Developer Console" versus "Claude Console" as a minor variation and marked that answer correct.